Self-initiated review passes after the work is done add time and token usage. Claude Sonnet 5.5 can do this when its effort, the parameter that governs thinking, tool calling and self-verification, is set to `xhigh` or `max`. The fix is an addition to the system prompt that holds the model's extra work to the task at hand. Copy it from the Prompting Claude Sonnet 5.5 guide, where it is listed under "Thoroughness at `xhigh` and `max` effort".